**Q: Our Primary Owner just applied the HIPAA configuration. I manage the laptops. How do I check that it took effect for Cowork?**

Run a four-step check on one managed macOS or Windows computer. It applies to Cowork (local mode), meaning Cowork running locally in Claude Desktop, under either the unified HIPAA configuration (a Claude Enterprise setting) or the earlier local-mode one.

1. Ask an Owner to confirm that Cowork is on in **Organization settings > Cowork**.
2. Quit Claude Desktop and open it again.
3. Confirm that the account menu shows a **HIPAA configured** label.
4. If you use Cowork monitoring, run a Cowork task and confirm that your collector's events contain no prompt text, model responses, or tool inputs.

The label looks the same under both configurations, so it doesn't tell you which one you have.